Priyanka, who leads budgeting at a chain of fitness studios, built her expected case on Monday, her optimistic case on Wednesday and her pessimistic case the following week. In the meeting she could not say whether a revenue gap came from a deliberate assumption or from the three files being structured differently.

The fix with Claude is to name all three scenarios in one request:

```
run base, upside, and downside scenarios
```

Calling for the three cases in a single run keeps them on the same driver tree, the structure that links business inputs to the forecast's results. With that structure held constant, the only thing that differs between base, upside and downside is the assumptions, and those are choices Priyanka can defend. She includes the line in the same prompt that tells Claude to pull in the latest actuals and extend the model.